**`inputs` in a Claude Approvals classifier**

The `inputs` key in a custom classifier's `def.yml` defines values that a rule can set for a run. Each input takes a `default`, plus either `values` or `min` and `max`. A rule then sets the input in parentheses after the classifier's name, as in `repo/change_risk(rigor=thorough)`. The classifier's prompt should say what each value changes. Claude Approvals is in public beta for Team and Enterprise plans.

```yaml
# .claude/classifiers/change_risk/def.yml
inputs:
  rigor: { values: [quick, thorough], merge: right, default: quick }
```